A support ticket lands in Tomás's inbox: a translator installed his terminology plugin, found it listed on both her phone and her laptop, and says part of it seems to be missing on the phone. Tomás's first guess is that his listing only half published.

Publishing isn't necessarily the problem. A plugin bundle with the status **Published** in the developer portal at claude.ai/directory/manage appears in the one directory that claude.ai, the Claude desktop and mobile apps, and Cowork share. Being listed on all of those surfaces does not mean every part of the plugin runs on all of them, because which of a plugin's components load depends on the surface. Tomás should confirm the status reads **Published**, then compare his plugin's components with Anthropic's "Plugin feature support across platforms" reference, which lists what loads where, before he treats the report as a bug.